The scope `read:compliance_user_data` opens seven Compliance API endpoint families: chats, files, projects, project attachments, sessions, users, and group members. Only a Compliance Access Key created in claude.ai can carry it, and a Console Admin API key gets a 403 from these endpoints. The scope covers reading. For deletes, the Compliance Access Key also needs `delete:compliance_user_data`.